One cache marker is enough to cover both the tools and the system prompt of a Claude API request. In Go, the marker belongs on the last system text block. The Claude Go SDK models the system prompt as a slice, `[]anthropic.TextBlockParam`, held in `System` on `MessageNewParams`, and the field to fill in on that closing element is `CacheControl`. When the slice has a single block, that block is also the last one:

```go
System: []anthropic.TextBlockParam{{
    Text:         supportAgentPrompt,
    CacheControl: anthropic.NewCacheControlEphemeralParam(),
}},
```